Keeping context across a commercial claims file of hundreds of pages separated the models in one insurance technology evaluation: rivals "just lost the thread," according to executive Bill Pieroni, while Claude kept it. The testers also saw explanations that a compliance officer could approve with no translator, instruction adherence that held over a ten-case demo, and stronger first-pass correctness on complex logic with none of the retry loops others required. The evaluation was DXC Technology's, reported in Anthropic's case study, which does not give the versions tested.